A Zoom App, as the Zoom plugin's `zoom-apps-sdk` skill describes it, has three parts. The frontend runs in Zoom's embedded browser, the backend handles OAuth and API calls, and the Zoom Apps SDK serves as the bridge. The skill, found in the anthropics/knowledge-work-plugins repository, ranks its architecture document (`concepts/architecture.md`) first among its most critical documents and says of this pattern, "Without this, nothing else makes sense."